Hana asked Claude to break a C# file on purpose and repair it, expecting an error summary under the bad edit. The conversation showed nothing, even though she had installed the `csharp-lsp` code intelligence plugin in Claude Code.

When the `Found N new diagnostic issues in M files (ctrl+o to expand)` line is absent, the place to look is the plugin error list. In her terminal session, Hana runs `/plugin` and opens the **Errors** tab. She looks for a row in this form:

```
Executable not found in $PATH: "<binary>"
```

The name in quotes is the language server binary she has to install. For `csharp-lsp`, that binary is `csharp-ls`, a .NET tool, and the plugin's README gives the install command. If the tab has no such row, she moves on to the code intelligence troubleshooting guidance.